While helping a newcomer, a community volunteer called Anselm wants to point at one walkthrough for contributing a Model Context Protocol (MCP) proposal and one quick lookup for naming rules. He also plans to fix a sentence about the workflow and wonders whether one edit is enough.

SEP-1850, accepted on 2025-11-28, assigns two files these roles for SEPs, MCP's proposals. `docs/community/sep-guidelines.mdx` serves as the contributor-facing instructions, so it suits the newcomer. `seps/README.md` is the concise reference for formatting, naming, sponsor responsibilities and acceptance criteria, so it suits a quick check. A sponsor is the Core Maintainer or Maintainer who champions a SEP through review. Both documents must reflect the pull request-based workflow and be kept in sync, so Anselm should check the second file whenever he changes how the first describes the process.